`system`, `description` and `metadata` are optional fields of `agents.create()` in Claude Managed Agents. `system` is the system prompt that defines the agent's behavior and may run up to 100K characters. `description` describes the agent in up to 2048 characters. `metadata` is an object of arbitrary key-value pairs, limited to 16 pairs, with keys of at most 64 characters and values of at most 512.